**If I turn off Allow local MCP servers in the Enterprise Admin Console, does that stop every MCP server running on a developer's machine, including ones on localhost?**

It stops only the local (stdio) ones. With that switch off on the **Connectors** page, Claude Code 2.1.335 or later doesn't start the stdio MCP servers that developers, projects, and plugins add. A server at a URL isn't covered, even when the address is `localhost`. Expect two consequences. The affected servers disappear from `/mcp` in Claude Code, so tell developers about the change. A hook that checks tool calls through one of those servers also stops checking the calls, so review your hooks before you turn the switch off.